A pastry chef asks Claude three things in one afternoon: why egg whites foam, how to scale the recipe she pasted in, and a question that sends Claude off to search. She wonders whether all three replies draw on the same store of knowledge.

They don't. Claude has two places to get what it knows about the world. One is parametric memory, the knowledge baked into the model during training. The other is the current context, which holds whatever she put into the conversation and whatever Claude looks up on its own.

Her foam question can be answered from training, the scaling depends on her pasted recipe, and the third reply rests on search results. For any answer she plans to rely on, she can ask herself which of the three supplied it, which helps her anticipate where a mistake might occur.